`evaluate_db_rerank` is the Python function that measures reranking performance in the Claude Cookbook guide "Enhancing RAG with contextual retrieval" (September 13, 2024). It relies on the `cohere` package and builds its client from an environment variable, so a Cohere API key must be set in `COHERE_API_KEY` before the function runs. The client is stored as `co`.

```python
import cohere

co = cohere.Client(os.getenv("COHERE_API_KEY"))
```